Lena designs the loading indicator for a research tool built on the TypeScript Agent SDK. She wants to know how long people typically wait before the response produces any content at all, reasoning included, and a stopwatch on screen recordings gives her rough numbers only.

The field for this is `first_content_frame_ms` on `SDKResultMessage`, the SDK's final result message. It is the time in milliseconds until the first `content_block_start` or `content_block_delta` stream event. Thinking blocks count as content, so the figure can mark the start of thinking and not the start of the written answer.

```typescript
function firstContent(message: SDKResultMessage) {
  return message.subtype === "success" ? message.first_content_frame_ms : undefined;
}
```

Lena's team needs Agent SDK v0.3.260 or later. The field is optional and is present on the success arm only, so results with an error subtype contribute no sample.